**Does turning on adaptive thinking also return the reasoning text?**

*My understanding was that enabling thinking in the Claude API means I get to read the thoughts. True on Opus 4.7 and newer?*

Not by default. The `thinking` parameter has a separate `display` field, which controls whether thinking text is returned. On Opus 4.7 and later, Sonnet 5 and later, Fable 5/5.1/5.2 and Mythos 5/5.1/5.2, `display` defaults to omitted, so the thinking text you receive is empty. To get readable content you have to opt in to summaries, written here as an Anthropic Python SDK argument:

```python
thinking={"type": "adaptive", "display": "summarized"}
```

With `{"type": "adaptive"}` alone, an empty thinking text on these models is expected behavior, and the thing to change is the request, since no parsing fix will fill it in.